**Keeping the ability to reconnect to a long remote task**

Getting back to a long Claude Code task on a remote machine depends on Claude Desktop reconnecting to its SSH session. That reconnection isn't guaranteed if the app updated while the task was in progress. The precaution is a matter of order: bring Claude Desktop up to date before you send the long task, so that an update is less likely to land in the middle of the run.